**Three ways Token Weather and Claude Code measure a context window: a comparison**

Token Weather is a Claude Code mod, from the anthropics/claude-code-playground repository, that draws a forecast of the context window in the band above the prompt. A user who runs it can see three indicators of context use, and each one measures against a different baseline.

| Indicator | Measured against | Kind of figure |
|---|---|---|
| Token Weather percentage | The full context window | Absolute |
| Token Weather chart bars | The fullest turn shown in the chart | Relative |
| Claude Code's "context used" notice | The auto-compact point | Counts toward a limit below the full window |

The first and third rows can disagree. Because the auto-compact point is lower than the full window, Claude Code's notice can show a higher number for the same session. In the mod's testing, the band read 81% at the moment the notice read 90%.

The second row answers a different question. The chart covers the last 12 turns with block characters, and its bars are scaled to the fullest of those turns. Growth from one turn to the next is therefore visible even when the window is nearly empty. A tall bar shows the relative shape of recent use, while the percentage reports how much of the window is actually taken.

Window size matters as well. The forecast word is ☀ Clear whenever use is under 25%. On a 1M-token window, ordinary work keeps the band at ☀ for a long time, and the mod's README states that this reading is accurate.